**An onboarding script with an obsolete sign-in step**

Farid maintains the laptop setup script for new hires. One part enables an experimental way of signing in to the company's MCP servers, the connections that give Claude Code extra tools. It sets `CLAUDE_CODE_ENABLE_XAA` and calls `claude mcp xaa`. A new developer reports that the step doesn't work on a fresh install.

Claude Code 2.1.352 (December 17, 2026) removed that experimental sign-in. The removal covered `CLAUDE_CODE_ENABLE_XAA` along with `claude mcp xaa`, `--xaa`, `oauth.xaa` and `xaaIdp`. The affected servers moved to normal OAuth sign-in in `/mcp`.

Farid deletes those references from his script and configuration, and he tells new hires to sign in from a Claude Code session with:

```
/mcp
```